**Letting the startup line be read aloud completely**

When Claude Code launches in screen reader mode, it prints a confirmation line and then waits three seconds before drawing the interface, so that fresh output does not cut the speech short. Pressing any key ends the wait at once. You can lengthen it to as much as ten minutes (`600000` milliseconds) or remove it with `0`. The value is read from `CLAUDE_AX_STARTUP_QUIET_MS`, an environment variable that works on v2.1.217 and newer and is not honored in project or local settings. To skip the wait:

```bash
export CLAUDE_AX_STARTUP_QUIET_MS="0"
```